A remote feature flag lets an architecture firm's code-compliance assistant tune its consulting setup without a redeploy. Each time someone flips it, a few open conversations that use thinking start returning 400 errors, though the messages were never touched.

The flag changes the definition of the advisor tool, a Messages API beta (header `advisor-tool-2026-03-01`) through which an executor model consults an advisor model. Changing its `model`, `max_uses`, `max_tokens` or `caching` counts as an edit to `tools`, and so does removing it. Such an edit invalidates the thinking blocks already in the history. If the executor model runs the prefix check, the request can then get a 400 error.

To continue, set `thinking.block_binding.prefix_mismatch_behavior` to `"drop_block"` on that request and every later one; this beta setting needs the `thinking-binding-controls-2026-08-01` header.